# Runbook: rotating API keys in a Claude Console organization

Key rotation with the Claude Admin API is only partly automatable. The API can read existing API keys, rename them and change their status, but it has no way to create one. Every new key comes from the Claude Console.

**1. Get a credential.** Someone with the admin organization role creates a Console Admin API key (`sk-ant-admin...`) or signs in with the `org:admin` scope. No other role can do either.

**2. Confirm the organization.** With the Python SDK client using that credential, check where it belongs:

```python
client = anthropic.Anthropic()

organization = client.organization.retrieve()

print(f"id: {organization.id}")
print(f"name: {organization.name}")
```

**3. Take inventory through the API.** Read the existing keys and audit each key's `expires_at`. Rename any key whose name doesn't say what it serves.

**4. Choose the type of each replacement.** A personal key stops working when its user is removed from the organization, which makes it a fragile choice for a shared job. A service account key acts as a non-human identity (`svac_...`) and keeps working after the user who created it is removed.

**5. Create the replacements by hand.** This step happens in the Claude Console, so schedule a person for it.

**6. Retire the old keys.** Once a workload runs on its new key, change the old key's status through the API, and check that the request succeeded, since a failed one leaves the access in place.

**Warning.** Archiving a service account stops its keys from working. If the replacement key belongs to the same service account as the old one, archiving that account takes down both.